The operations director of a music school wrote its AI use policy from what Anthropic publishes about data handling, and he worries about missing a change. So far his method has been an occasional web search.

Claude admins have specific places to follow instead. For ongoing news, there are the Help Center release notes and the in-product notifications in Claude. For the underlying documents, he clicks Subscribe to updates on the Anthropic Trust Center, and he keeps an eye on two more pages, the Privacy Center and the Commercial Terms. For most Team plans, the Commercial Terms are the agreement accepted at signup. A change in how Anthropic handles data is a reason to revisit the school's policy ahead of the regular 90-day review.